Filling in the header of his first Model Context Protocol (MCP) proposal, Omar reaches the line asking who backs it. He considers typing only his Working Group's name, and he is not sure who will keep the labels up to date afterward.

Under SEP-3398, the MCP release cycle proposal accepted 2026-10-14, the Sponsor field names a person: the Maintainer or Core Maintainer who acts on behalf of the sponsoring group. That person is responsible for the SEP's status, labels and implementation tracking.

For a proposal sponsored by a Working Group, a qualified Working Group lead may fill the role. When the Core Maintainer group is the sponsor, the Core Maintainer it designated does so. SEP-3398 itself is an example: its Sponsor field lists Kurtis Van Gent, on behalf of the Core Maintainers.